**Q: I never listed any metrics for my hillclimb flow, yet the report shows columns named after my grader's outputs. Where did they come from?**

The built-in adapter inferred them. When `_state.json` has no `metrics` field, `adapter.load()` in the Claude API skill's hillclimb eval tooling takes the union of the `grade` keys and uses that as the metric list. If some results are graded under `accuracy` and others under `tone`, both become metrics. That behavior is consistent with `metrics` being required in the hillclimb v2 schema, because the schema describes what the adapter produces for the renderer, not a strict format that the files on disk must follow. To control the list yourself, declare `metrics` in `_state.json`, and the adapter passes it through.